Timeouts are among the best practices for streaming from the Claude API with the Python SDK: code that streams responses should set timeouts that are appropriate for the application. The practice stands alongside others for streams, which include flushing output with `flush=True`, handling partial responses after an interruption, and tracking token usage through the `message_delta` event.